**Feasibility checklist: automating an application that has no API**

A team wants an agent to operate an internal tool that offers only a web or desktop interface. The browser and computer toolsets in Anthropic's SDKs are made for this: the agent works in a browser or on a desktop, so the application needs no programmatic interface. Confirm these points before starting.

**Language.** Both toolset classes are available in the Python SDK and the TypeScript SDK.

**Maturity.** Both classes are in beta.

**Model.** Pick one of the fourteen supported models:

| Family | Model IDs |
|---|---|
| Fable | `claude-fable-5-2`, `claude-fable-5-1`, `claude-fable-5` |
| Mythos | `claude-mythos-5-2`, `claude-mythos-5-1`, `claude-mythos-5` |
| Opus | `claude-opus-5-6`, `claude-opus-5-5`, `claude-opus-5`, `claude-opus-4-8` |
| Sonnet | `claude-sonnet-5-6`, `claude-sonnet-5-5`, `claude-sonnet-5` |
| Haiku | `claude-haiku-5-5` |

**Platform.** The toolsets are in beta on the Claude API, Amazon Bedrock, Claude Platform on AWS, Claude Models on Google Cloud (Anthropic managed and Google managed), and Microsoft Foundry. On any of these other than the Claude API, the code creates that platform's SDK client.

**Driver.** The team must supply a driver, the component that operates the browser or desktop. Look at providers' drivers first, since an agent built on one is only a few lines long. Plan for a custom driver, written with a browser automation library such as Playwright, only if none of them fits, and treat it as advanced work.

**Reference code.** A team that does write a browser driver can study the example in the `browser-toolset` directory of the claude-quickstarts repository. It exists in Python and TypeScript and controls Chromium through the Chrome DevTools Protocol (CDP). It isn't production code.